**Prompt text from our OpenAI-style Claude calls began arriving at our telemetry collector. We changed nothing. Bug?**

It's expected if that destination is set to Full content. On December 15, 2026, API tracing on the Claude Platform began covering the OpenAI-compatible endpoint, `POST /v1/chat/completions`. Requests to it got a span named `anthropic.chat.completions.create`.

Because the endpoint became traced, a telemetry destination set to Full content also received the prompts and responses of those requests. No change to your application was involved. Look at the setting on the destination that is receiving the text, and search for that span name to confirm which traffic it came from.